Rafael supports Linux desktops at an engineering consultancy that manages Claude Desktop through the Enterprise Admin Console. The machines also carry a managed file that sets a connection. After he added a key from a newer release to that file, older machines still connected, but at the next launch they were using the file's settings, and idle sessions were no longer being deleted automatically.

This matches how Claude Desktop on Linux handles an unrecognized key in `/etc/claude-desktop/managed-settings.json` when the file also sets a connection. The file still applies. However, a device that uses the Enterprise Admin Console goes back to the file's settings at its next launch. Features that need Claude Desktop to read every key of the file, such as automatic deletion of idle sessions, can stay off.

Rafael should update each device before adding a key that its version doesn't recognize.